# Review of a draft runbook: distributing our plugins on claude.ai from github.com

The draft describes syncing our plugin marketplace, a private github.com repository that lists our own plugins, to our claude.ai organization. Four lines need changes.

> "Go to Organization settings, select Add, then Sync from GitHub."

This covers one layout only. **Add** > **Sync from GitHub** is right on the **Plugins & skills** page, but on the **Plugins** page the path is **Add plugins** > **Sync from GitHub**. List the remaining steps too: select **Connect to GitHub** and authorize if the dialog offers it, choose the private or internal repository, confirm that **Sync automatically** is on, choose **Default access**, and select **Create**.

> "Default access can be skipped."

Please remove this. Choosing **Default access** is one of the steps before **Create**, and it sets the availability that the plugins in this marketplace start with.

> "If automatic sync was off at creation, add the marketplace again."

There is no need to. Open the existing marketplace from **Marketplaces** in **Organization settings** and turn on **Sync automatically**. Should it show **No webhook yet**, select **Configure webhook**, followed by **Enable webhook**.

> "Members find the plugins in Organization settings."

**Organization settings** is where the repository is added, on **Plugins & skills** or **Plugins**. Members look under **Customize > Plugins**, where the synced plugins appear with the availability that we set. Add a note for members whose sidebar shows **Plugins** in place of **Customize**: they find them under **Plugins**. This applies whether the synced repository is on GitHub or GitLab.